Two backend developers share the same Amazon Bedrock setup for Claude Code and both use Sonnet 4.6. One can work in a mode that the other can't get, and the only difference between their laptops is how recently they updated.

The mode is Claude Code's auto mode, which has minimum versions on three providers: Amazon Bedrock, Google Cloud (Google managed), and Microsoft Foundry. On those providers, auto mode with Opus 4.6 or Sonnet 4.6 requires Claude Code v2.1.328 or later. With Haiku 5.5, it requires v2.1.293 or later.

The developer who is left out runs v2.1.300. That version is new enough for auto mode with Haiku 5.5 on Amazon Bedrock but too old for Sonnet 4.6 or Opus 4.6. Updating Claude Code to v2.1.328 or later meets the version requirement for all three models.